**I script workspace creation in Go. Can the bucket be set at creation time, and is it safe to retry on errors?**

Yes to the first part. For Enterprise Frontier Safeguards (EFS, beta), put the settings you'd use for an attach into the Admin API's Create Workspace request, and the workspace starts with your customer-owned bucket attached. The parameter is `inference_data_privacy`, spelled `InferenceDataPrivacy` in Go and C# and `inferenceDataPrivacy` in Java and PHP. It holds `safeguards_storage` of type `external` with your `external_storage_id`, plus `human_review` of type `disabled`. The new workspace uses EFS even when your organization has Legacy Zero Data Retention (ZDR).

Blind retries are a problem. A response of `workspace_created_incomplete` means the workspace already exists, so your script must not resend that request.